**Q: We run Claude Security pull request reviews and also scheduled scans on Bedrock. My understanding is that the sign-in needs one subject for pull requests and another for every branch we scan. Is that right?**

That is right. For the Claude Security Plugin's GitHub Action, Amazon Bedrock and Foundry match full OIDC subjects, each built on the repository's base subject, `<subject>`. Pull request reviews use `<subject>:pull_request`. Scheduled and manual scans use `<subject>:ref:refs/heads/<branch>`, and each branch that such a scan runs on needs its own entry. To get `<subject>`, run `gh api repos/OWNER/REPO/actions/oidc/customization/sub --jq .sub_claim_prefix`, then add the suffixes to what it prints.